`budget_tokens`, the manual thinking budget in the Claude API, is removed on Claude Opus 4.7, Claude Opus 4.8 and Claude Sonnet 5. The two Opus models support adaptive thinking only, and they remove sampling parameters as well. Sonnet 5 handles sampling differently: it rejects non-default values, and on API version `2026-10-21` it rejects any value.